Reconstructing an entire agent run at any point is possible when each model call, tool call and result is kept in an append-only log called a session. Two more benefits follow, Anthropic says, when the harness calling the model is split from the code-execution sandbox: reasoning by Claude does not have to wait for a container to exist, and credentials remain far from the sandbox. The product built on this split is Claude Managed Agents.